Out of habit from web projects, Priya Nair typed `localhost` as the callback address when she registered Claude Desktop with her university's identity provider. A colleague asked whether that matches what the app actually sends.

It does not match by default. When Claude Desktop signs a user in to a bootstrap server (the HTTPS endpoint that hands out per-user configuration) through a separate identity provider with PKCE, it sends `http://127.0.0.1:<port>/callback`. Priya should therefore register the redirect URI with `127.0.0.1`.

An override exists for providers that accept only `localhost` in a registered redirect URI. In that case she sets the `redirectHost` field of `bootstrapOidc`, the key holding the OIDC parameters, to `localhost` and registers `http://localhost/callback`. If she has also set a redirect port, the URI she registers is `http://localhost:<port>/callback`.